"Use my Claude login" reads the draft label on a pet-sitting marketplace's registration screen, written by a developer who wanted a friendly tone. That wording isn't among the phrases listed for the Claude sign-in button of Claude Platform OAuth. The button can carry any of these six:

- Sign in with Claude
- Sign up with Claude
- Continue with Claude
- Log in with Claude
- Link your Claude account
- Link your Claude identity

Because the choice among the six is open, the developer can match the screen's existing vocabulary. "Sign up with Claude" suits the registration form for new sitters, and "Log in with Claude" suits a page whose heading already says "Log in". Claude Platform OAuth is a Beta Service, meaning prerelease software that can change during the beta and might not be suitable for production use.